A newsroom's headline helper tags its Claude requests with extra HTTP headers. Over time, different people added them in different places: on the client, on individual calls and through deployment configuration. Now the team is upgrading the `anthropic` Python SDK from 0.x to 1.x.

Header maps, meaning collections of header names and values, need checking during this upgrade. They can be supplied through `default_headers`, `extra_headers` or `ANTHROPIC_CUSTOM_HEADERS`.

```bash
rg -n -F -e default_headers -e extra_headers -e ANTHROPIC_CUSTOM_HEADERS .
```

At each hit the team looks for two things. The first is the same header written in duplicate casings, such as their own `X-Desk` alongside `x-desk`. The second is any value given as `bytes`, such as `b"sports"`. Header maps showing either trait go on the upgrade checklist, which the team verifies by re-running the search at the end.